Pulling the key information out of legal documents, and speeding up research as a result, is a task that Claude can handle by summarizing those documents. Among Anthropic's in-depth production guides to common Claude Platform use cases, the one that covers how to build this is called legal summarization.